Only one model consistently reached 100% success when Block ran its own benchmark tests, and that model was Claude 3.5 Sonnet. The benchmarking concerned codename goose, Block's open source AI agent, where the company found Claude ahead of other models consistently up to the time of Anthropic's case study. Principal Data and Machine Learning Engineer Bradley Axen limited the claim to the tasks Block specifically cares about measuring, saying the Claude family had performed best on those.